**Creating a first SSO profile for Claude Code and Amazon Bedrock**

People who reach their AWS account through IAM Identity Center use an SSO profile to give Claude Code credentials for Amazon Bedrock. If you lack that profile, start by collecting two values: the SSO start URL and the SSO region. They appear in the AWS access portal under **Access keys**, and an AWS administrator can also supply them. Enter them at the prompts of the AWS CLI command that builds the profile:

```bash
aws configure sso
```